**`eventsListChanged` on `subscriptions/listen`**

`eventsListChanged` is an optional boolean that the Model Context Protocol (MCP) Events extension (SEP-3415, Final, created 2026-10-05) adds to the `notifications` filter of `subscriptions/listen`. Setting it to true opts the client in to `notifications/events/list_changed`, the message announcing that a server's event types changed. That notification travels only on a `subscriptions/listen` stream, and only to clients that opted in. The field's TypeScript definition:

```typescript
export interface SubscriptionFilter {
  // Other existing fields...
  /**
   * If true, receive notifications/events/list_changed.
   */
  eventsListChanged?: boolean;
}
```